After adding monitoring to the entry point of a comic-shop pull-list assistant, the developer starts planning a second change: editing the line that constructs the Claude client so that it receives the monitoring object too.

That edit is unnecessary. When an OpenTelemetry tracer provider (the object through which spans, or timed records of operations, are produced) is registered globally, the Anthropic TypeScript SDK client needs no `openTelemetry` option. A bare constructor is enough for calls to be traced:

```typescript
trace.setGlobalTracerProvider(provider);

const client = new Anthropic();
const message = await client.messages.create({
  model: "claude-opus-5-6",
  max_tokens: 1024,
  messages: [{ role: "user", content: "Suggest a new series for this reader" }],
});
```

One condition applies: the registration has to happen before the first call that should be traced. `trace` is imported from `@opentelemetry/api`, and `Anthropic` from `@anthropic-ai/sdk`.